Ingrid wrote an MCP tool that lets Claude pull reports for a bakery chain. Whenever something fails, her function hands back a dictionary like `{"error": "..."}`. The text reaches Claude, but the result isn't marked as a failure.

Every tool result includes a field called `isError`, which is true when the tool failed. Returning the message leaves that field not set to true, so the failure looks like a successful answer. In version 2 of the MCP Python SDK, the tool should raise `ToolError` for each problem it can run into:

```python
from mcp.server.mcpserver.exceptions import ToolError

raise ToolError(
    "The date range is too long. "
    "Request one month at a time."
)
```

Raising it stops the function, sets `isError` to true and sends the message. An ordinary exception such as `ValueError` isn't a substitute: it sets `isError` but doesn't deliver the message.